A Hosted on Anthropic deployment is what Microsoft Foundry requires before a PDF can be passed to Claude by `file_id`. That identifier belongs to a file uploaded with the Files API and appears in a `document` block as `"source": {"type": "file", "file_id": file_upload.id}` in Python, where `file_upload` is the upload result. PDF support on Microsoft Foundry is offered through the Messages API and includes all Claude models, with the deployment condition applying to `file_id` sources.